On Claude Platform, someone outside your email domain can't fill the security role in your application, and neither can someone who is reachable only during business hours. Anthropic asks for availability 24/7. This person is the security contact listed when a company applies for Enterprise Frontier Safeguards, the beta program, in the Verification Portal. The same-domain condition is stated for Claude Platform applicants, while the 24/7 requirement also holds on Claude Platform on AWS and Claude Models on Google Cloud (Anthropic managed).